**If the Claude API refuses my request with `api_key_requester_unconfirmed`, nothing was changed at all. Correct?**

Not always. This HTTP 403 Organization error means the API could not confirm that the request came from your organization, so it refused a change to an API key. What is left behind depends on the operation you attempted:

- If you were updating an API key, the key did not change.
- If you were archiving a service account, the account is archived, but some of its API keys are not.
- If you were removing a user, that person is still a member, though they may be signed out and some of their API keys may be turned off.

Only the first case matches your assumption. The same request can safely be sent again.